**Could I save my MCP server's token as an `environment_variable` credential and have the agent pick it up from there?**

That type won't authenticate the MCP connection. Claude Managed Agents has one way to authenticate an MCP (Model Context Protocol) server: a vault credential of type `mcp_oauth` or `static_bearer` whose `mcp_server_url` matches the server. Attach the vault at session creation:

```json
{
  "agent": "agent_abc123",
  "environment_id": "env_abc123",
  "vault_ids": ["vlt_abc123"]
}
```

When the agent connects to a server at the matching URL, the token is injected automatically. With `mcp_oauth`, tokens are also refreshed for you through the standard OAuth 2.0 `refresh_token` grant. The `environment_variable` type serves another case: CLIs, SDKs and `curl` calls that authenticate through an env var.